**Every answer I get from the Claude API ends with "change line 12 to this." Is there a built-in way to have the edit land in the file itself?**

Yes: add the text editor tool to your Messages API request. Anthropic defines its schema, so you declare it by type (`text_editor_20250728`) and name (`str_replace_based_edit_tool`). With it, a supported model such as `claude-opus-5-6` can view and modify text files directly, working hands-on to debug, fix and improve them instead of only proposing changes. That applies to source code and to other text documents. The tool is client-side, so Claude requests each view or edit and your application carries it out in your own environment.